# Runbook: what shutdown does in a Python async tools agent

**Scope.** An agent modeled on Anthropic's Python loop for async tools on the Claude Messages API. It sends requests with the synchronous `anthropic.Anthropic(max_retries=10)` client through `client.messages.create(model="claude-opus-5-6", max_tokens=16000, tools=tools, messages=messages)`, and slow tools run on a `concurrent.futures.ThreadPoolExecutor`. The 10 retries, up from the SDK's default of 2, keep a short API overload from ending the loop while a call is running. When the loop does end, normally or by an error, the steps below run in `finally`.

**State at exit**, all keyed by `tool_use` id:

- `running`: futures of calls with no final result in `messages`.
- `packages`: what identifies each running call's work.
- `last_results`: the results in the last message, if Claude hasn't responded to it.

**Steps**

1. Collect finished futures without waiting. If `future.exception()` returns an error, the tool raised in the background: write `"status": "failed"` with the package, error type and message. Otherwise use `future.result()` as `content` and omit `status`.
2. Close out the rest, using `packages` to name the work.
3. Signal the tools, shut down the pool, and add the results to `messages`.

```python
for tool_use_id in running:
    content = f"{packages[tool_use_id]}: This tool call was stopped before it finished. Its outcome is unknown."
    unsent.append({"type": "tool_result", "tool_use_id": tool_use_id, "content": content, "status": "failed"})
running.clear()
packages.clear()
stop.set()
executor.shutdown(wait=False, cancel_futures=True)
```

Here `unsent` starts as the list from step 1, and `stop` is a `threading.Event`.

**Notes.** None of this calls the API. The results count only if the conversation is sent again later, so save `messages` at this point even after a failure. Every slow tool must have its own time limit and must halt when `stop` is set, along with its child processes.